Suppose a team has connected an MCP implementation to a real authorization server using OAuth 2.1, Protected Resource Metadata (RFC 9728), Dynamic Client Registration (RFC 7591), or Client ID Metadata Documents, and found places where the current Model Context Protocol authorization spec did not hold up. An account of that integration and its shortfalls is a deployment experience report, and the MCP Authorization Interest Group collects them.